A second-year history student signed in to Claude through her university and assumed she was on the same kind of plan as her roommate, who pays for Claude Pro. She wanted to know which rules applied to her. Her account is a Claude for Education account, which is tied to her university's Claude for Education partnership with Anthropic. Claude for Education is a commercial product, in the same group as Claude for Work and the Anthropic API. Her roommate's plan belongs to the other group: Claude Free, Pro and Max are consumer products, and that remains true when accounts on those plans use Claude Code. When she looks for information about her data, she should read what Anthropic says about Claude for Education, not the material written for Free, Pro or Max accounts.